**Pointing a hook at a project script by full path**

Hook scripts in Claude Code should be specified by full path rather than a relative one. A path that begins at the project root does the job, and it takes double quotes around it when the command hook is written in shell form but none when it is written in exec form. The placeholder that supplies the root is `${CLAUDE_PROJECT_DIR}`.

```text
shell form: "${CLAUDE_PROJECT_DIR}/.claude/hooks/run-tests-async.sh"
exec form:  ${CLAUDE_PROJECT_DIR}/.claude/hooks/run-tests-async.sh
```